Enterprise Frontier Safeguards (EFS, in beta) is not a HIPAA-eligible service, and a Business Associate Agreement (BAA) does not cover it. On Claude Platform on AWS, do not send protected health information (PHI) to any workspace that uses EFS. Workloads that handle PHI belong in a separate organization that has HIPAA readiness turned on.